**`oid` matching and rule disabling as controls on Entra tokens**

`oid` is the claim carrying a managed identity's object ID in a Microsoft Entra token. An Anthropic federation rule that matches tightly on `oid` limits which identities can exchange a token for Claude API access. The rule is also the control to use after a leak: if an Entra token is exposed, disable the federation rule.

```json
"claims": {
  "oid": "9f8e7d6c-1a2b-3c4d-5e6f-...",
  "tid": "<TENANT_ID>"
}
```

Here `tid` holds the Entra tenant ID.